Once a marketplace in a Claude Enterprise organization contains 1,000 plugins, creating another one there returns `400`, the same status given for a Git-synchronized marketplace. The way forward is another `manual` marketplace or, for Git content, a change to the repository. Personal marketplaces are closed to these uploads too and produce `403`, while an ID from outside the organization's marketplaces produces `404` and should be replaced with one from the list marketplaces endpoint. Only an organization-owned `manual` marketplace is valid as `marketplace_id` on the Plugins API call `POST /v1/organizations/plugins`.